**We disabled all telemetry in Claude Desktop on 3P with the Locked down profile, so a crash can't send data anywhere. Correct?**

On Windows, that isn't guaranteed. The Locked down security profile stops Anthropic from receiving telemetry or logs from Claude Desktop on third-party (3P), but Windows Error Reporting is a separate path. If the app stops responding or crashes on a device where Windows sends optional diagnostic data, Windows can send Microsoft a dump of the app's memory. That dump can hold conversation text or a credential. To prevent the upload, exclude the app from Windows Error Reporting on those devices.